For months, a podcast network's developer has left a laptop awake so that a script can launch an agent each Monday at 7:30 AM Los Angeles time to draft show notes. She wants that timing to live on the server side.

A scheduled deployment in Claude Managed Agents (beta, header `managed-agents-2026-04-01`) creates a session on a recurring timetable. Its `schedule` has an `expression` in standard POSIX cron, with five fields in the order `minute hour day-of-month month day-of-week`, and a `timezone` given as an IANA identifier. In the Python SDK, which sets the beta header automatically:

```python
deployment = client.beta.deployments.create(
    name="Monday show notes",
    agent=agent.id,
    environment_id=environment.id,
    async_tools={"type": "enabled"},
    initial_events=[
        {
            "type": "user.message",
            "content": [{"type": "text", "text": "Draft this week's show notes."}],
        },
    ],
    schedule={
        "type": "cron",
        "expression": "30 7 * * 1",
        "timezone": "America/Los_Angeles",
    },
)
```

Here `30` is the minute, `7` the hour and `1` the weekday.